Hélène, a local reporter, is writing about a businessman who owns a chain of garages. She needs two things: the list of sites that his main company operates, and the other companies that he runs.

Both lookups are among the functions of Contract-Factory — Sociétés & SIREN, a plugin on the Claude marketplace that uses official data from France's National Business Register (RNE). First, it can list a French company's establishments together with their SIRET numbers, which gives Hélène the sites. Second, it can start from a person and find every company that this person manages, which gives her the rest of his businesses. The plugin's tool list includes `get_etablissements` and `get_dirigeant_companies`, whose names use the French words for establishments and for a company director. The plugin is provided by Contract-Factory, a French company-formation platform.